`/cd` moves a Claude Code session to a different directory. Claude Code stores sessions per project directory, and the move relocates the session to the new directory's project storage. Afterward the session appears in that directory's session picker, the list of saved conversations you open with `claude --resume`. A moved session can also be resumed from any directory with `claude --resume <session-id>`.